The corrected files for a fitness studio's class-description plugin were uploaded an hour ago, yet instructors are still working with last month's wording. The developer had switched everyone to that older version when a content scan withheld the plugin.

That switch explains the delay. In Claude Platform's Plugins API, giving back a withheld plugin (organization-owned, in a `manual` marketplace) by making an earlier version the served version pins the plugin permanently. A pinned plugin serves a fix only when someone chooses it.

Two steps finish the job. First, the developer reads the fixed version's `content_scan` and waits until it shows `pass` or `warn`. Then the developer sets `served_version_id` to that version's ID. If the scan returns another result, such as `fail` or `unknown`, the field stays on the older version while the scan result is dealt with.